A team whose docketing system holds the authoritative record of its matters has two ways to make that portfolio available to a docket-monitoring agent: put an MCP in front of the system, or schedule a sync into the config path. The step matters because the agent looks in the team's litigation-legal configuration for `matters/_log.yaml` and for each matter's `docket_id` and `court`. Loading the portfolio this way is one of the adaptation steps for `docket-watcher`, a managed-agent template in Anthropic's anthropics/claude-for-legal repository.